**After a redeploy, every client reports skipped events**

Priya operates an MCP server that relays chat messages from a WebSocket feed. She redeploys it, and right afterwards her polling clients all receive `truncated: true`. She suspects a bug.

This is the behavior described in the non-normative SDK guidance of SEP-3415, the MCP Events extension (Final, created 2026-10-05). Her event type is emit-only: it has no check function, and `events/poll` reads from the SDK's in-memory ring buffer. The cursor, which marks a client's position, is then a sequence number local to that buffer and scoped to the process. Restarting the server invalidates every cursor, so each client gets `truncated: true`, meaning events were skipped, together with a fresh cursor to continue from.

Events emitted while the server was down cannot be recovered. A push-only upstream offers no stronger guarantee itself, and the design keeps her code to one `emit()` call per upstream event.